# Deleting a Cowork session on Pro, Max, and Ultra plans

Deleting a Cowork session on a Pro, Max, or Ultra plan also deletes the copies of local files that Claude fetched for it. Those copies exist because, when a task needs a file from your computer in the cloud, Claude fetches a copy of just that file through Claude Desktop. The deletion happens per Anthropic's data retention practices.